Anthropic's dcf-model skill, found in the anthropics/financial-services repository on GitHub, lists four quality-control practices for building a discounted cash flow (DCF) model. Calculations are cross-checked by verifying the math in multiple ways. Assumptions are stress tested by running sensitivity analysis to confirm that the model is robust. Formulas get a peer review, meaning someone else checks them. Versions are saved as the work progresses.